**If we don't send file contents to our server, is there anything left to judge an upload on?**

Yes. With Inference hooks file checks (beta, Claude Enterprise, **Check files** on), turning **Send file content** off doesn't remove label data. Two objects are in every file frame: `file.content`, which holds the file or explains why it wasn't sent, and `file.sensitivity_labels`, which reports what Anthropic found when looking for labels. With the setting off, those two fields of `file` can look like this:

```json
{
  "sensitivity_labels": {
    "type": "found",
    "labels": [
      {
        "type": "mip",
        "label_id": "33333333-3333-3333-3333-333333333333",
        "entra_tenant_id": "44444444-4444-4444-4444-444444444444"
      }
    ]
  },
  "content": {"type": "not_sent", "reason": "not_enabled"}
}
```

Here `mip` marks a Microsoft Purview Information Protection label.